**Q: In our Zoom Contact Center integration, events don't fire on switch or end. I suspect we attach the listeners too late. Plausible? Also, rejoining fails on mobile and I have no theory for that one.**

Your suspicion matches the fast decision tree in the Contact Center runbook of the partner-built Zoom plugin, from Anthropic's knowledge-work-plugins repository. When events don't fire on switch or end, it points to listeners that were not attached early enough. It names a second cause as well, listeners that were removed incorrectly, so check your removal code too.

The mobile problem has a different explanation. The runbook attributes a failed rejoin on mobile to a mismatch in the deep-link/scheme configuration.